**I teach 7th grade. I assumed worksheets from Claude's k12-lesson-differentiation skill would come with ruled writing lines under every question. Will they?**

Not by default. The `k12-lesson-differentiation` skill (anthropics/k12-teacher-skills) puts handwriting lines only under full-sentence answers. In K–5 they appear by default, while from grade 6 up Claude adds them when the teacher asks, so you would need to request them. Math work is done in open space without lines. A math task whose answer is a written response, however, follows the same handwriting-line rules as any other written answer. Whenever Claude draws lines, the skill requires them all to be the same distance apart.